**Q:** If I group by project and by tag together, how many rows should I expect, and will untagged work just vanish?

**A:** In the Usage and Cost Analytics API (project and project tag reports are in beta, for Claude Enterprise), grouping by both gives one row per combination of claude.ai project and tag value that has usage or cost. Untagged work stays in the report: `null` marks usage with no project or no tag value. A month grouped by project and the tag key `cost_code` might show these rows, with names standing in for project IDs:

| Project | `cost_code` | Cost (USD) |
| --- | --- | --- |
| Market analysis | `CC-4410` | $864 |
| `null` | `null` | $500 |
| Contract review | `CC-4410` | $300 |
| Office move | `null` | $150 |

Office move has no value, and the $500 row has no project.